`middleware:` is an argument of `Anthropic::Client` in the Ruby SDK for the Claude API, but `Anthropic::AWSClient` doesn't take it. Under API version `2026-10-21`, both clients send the key in `Authorization`, so a proxy or gateway that reads `x-api-key` needs a middleware that moves it back:

```ruby
send_x_api_key = lambda do |req, nxt|
  next nxt.call(req) unless req.headers["authorization"] == "Bearer #{api_key}"
  nxt.call(req.with(headers: {**req.headers.except("authorization"), "x-api-key" => api_key}))
end
```

With `Anthropic::AWSClient`, add `request_options: {middleware: send_x_api_key}` to each request.